**Is there a separate permission for archiving a session thread? Using Claude Models on Google Cloud (Anthropic managed).**

There isn't a thread-specific one. The Google Cloud IAM permission `sessions.archive` authorizes archiving at both levels, the whole session and a single thread inside it:

```
POST /v1/sessions/{session_id}/archive
POST /v1/sessions/{session_id}/threads/{thread_id}/archive
```

Note that `sessions.update`, the permission for sending events and changing session resources, isn't the one checked when you archive a thread. Of the three predefined roles, `roles/claude.user` and `roles/claude.admin` include `sessions.archive`, and the read-only `roles/claude.viewer` doesn't. A caller without the permission receives an HTTP 403 error from Google Cloud on either route.